# Onboarding conversation: agent sessions in the organization's numbers

Two colleagues discuss reporting for Claude Managed Agents (beta) on a new analyst's first day.

**Tomás:** Do agent sessions have a separate total somewhere?

**Wen:** They count toward the organization's totals in the Claude Console. You'll see them on the Usage page, `platform.claude.com/spending/api-usage`, and on the Cost page, `platform.claude.com/spending/cost`.

**Tomás:** I need to know which agent is the heaviest.

**Wen:** For tokens, open the Usage page and switch **Group by** to **Agent**. Programmatically, call the Usage and Cost Analytics API and group by `agent_id`. The same API accepts `session_id` if you want individual sessions.

**Tomás:** Our older script reads the usage report from the legacy Usage and Cost API. Are sessions included?

**Wen:** Yes, and two grouping fields tell you the account. `account_id` is the member who started the session, which covers Console starts and personal keys scoped to a single workspace. `service_account_id` covers sessions started with a workspace key or by a deployment. That usage has `null` for both `api_key_id` and `account_id`.

**Tomás:** Which of us created that service account?

**Wen:** None of us. Anthropic creates one, with an ID like `svac_...`, in each workspace where sessions run. It's absent from the list of service accounts we create, and the Admin API's service account endpoints won't return it.

**Tomás:** So how would I recognize it in the Console?

**Wen:** On the Usage page, the **Account** filter shows it by ID. If you group by **API key** instead, its usage carries the label **Managed Agents**.